No test transcripts were opened, so the developer of a wine-pairing app on the Claude API assumes his process is clean. He only sorted the per-case score history, spotted the cases stuck flat for three rounds, and aimed the next prompt edit at them. Two of those cases belong to the test set.

That is still a leak. Eval hill-climbing splits cases into train, which may be studied, and a held-out test set, whose change from the starting point is the final result. Feeding test-row movement into a proposed change leaks that held-out signal, even when only scores are involved. The file `trajectory/scores.tsv` shows how each case has moved across rounds, and it must be filtered to train rows only when picking focus cases. The analyzer subagent that proposes changes is also told plainly: "Do not reference test cases."